When Claude Tag uses its Datadog connector to query metrics, logs, or monitors over Datadog's HTTP API, the Datadog credential is added outside the sandbox. The injection happens at the network boundary. An admin enters the keys in the connect form under Claude's connectors, and the component responsible for injecting them is the Agent Proxy.